"Don't nitpick," "be conservative," and "only report high-severity issues" are code-review instructions that set a bar for what gets reported. Claude Opus 4.8 might follow them more faithfully than earlier models did. It might investigate the code just as thoroughly and identify the bugs, then leave out any finding that it determines to fall below the bar the prompt stated.